A graphic designer has heard that AI assistants can now plug into the apps he works in, and he would like to try it with the least possible effort. Anthropic's October 31, 2025 article "What is Model Context Protocol?" recommends starting by browsing for a Claude Connector that can be used immediately. Connectors are Claude's name for pre-built servers that speak the Model Context Protocol (MCP), an open standard for linking LLMs to external systems. They give Claude instant access to tools, databases and applications, along with a new set of capabilities. The steps are short: open Claude, browse the available connectors, and click to add one. The Canva Connector, for instance, lets Claude generate new designs directly within Canva.